**Q: I'm the Owner on our Enterprise plan and just switched Remote Control off, but a colleague's Claude Code session is still connected. Did it not work?**

It may simply not have caught up yet. When an Owner on a Team or Enterprise plan turns Remote Control off in Claude Code admin settings, sessions that are already connected disconnect too, but not at the moment you flip the switch. Each session disconnects the next time it refreshes your organization's policy, which happens about once an hour.

Check the version as well. This disconnect applies to already-connected sessions that run Claude Code v2.1.286 or later, so confirm that your colleague's installation is at that version or a newer one.